**New to the Claude Console. Where do I register my Azure Key Vault key? I can't find anything about encryption. Also, can I automate it?**

On Claude Platform, customer-managed encryption keys (CMEK) live under **Encryption keys** on the Claude Console's Data retention page. If that part of the page is missing, select **Organization** from the dropdown menu at the top. You need to be an Organization Admin, and CMEK has to be turned on for your organization.

Setup has two stages there: you add the Azure Key Vault key to the **Encryption keys** list, and then you attach it to a workspace. As for automation, Claude Platform lets you script adding and attaching the key with the Admin API instead of clicking through the Console.